**Grading strangers' code beside your own**

A coding-bootcamp platform has an agent that runs student submissions and writes feedback. The team now wants a second agent that edits the platform's own repositories, and reusing the same server looks cheapest.

In self-hosted Claude Managed Agents, these two jobs belong in separate deployments. Student submissions are untrusted code and the platform's repositories are trusted, and a deployment serves one tenant at one trust level. Each trust level therefore gets its own deployment with three things of its own:

* A database
* A server API key
* Workers, the programs that run the agent's shell and file tools in sandboxes

The same split applies when workers reach systems that only some callers may use. It is also how tenants are kept apart: if the platform later serves several schools as separate tenants, each school gets its own deployment.